**Q: I'm new to writing Claude Code plugins and I learn best from real code. What samples come with the plugin-dev toolkit?**

The plugin-dev README says every skill provides working examples, and it gives counts for five of them:

- **hook-development** has 3 complete hook scripts: bash, write validation and context loading.
- **mcp-integration**, which covers Model Context Protocol servers, has 3 server configurations: stdio, SSE and HTTP.
- **plugin-structure** has 3 plugin layouts: minimal, standard and advanced.
- **plugin-settings** has 3 examples: a read-settings hook, a create-settings command and templates.
- **command-development**, which covers slash commands, has 10 complete command examples, including review, test, deploy and docs.

Of those five skills, command-development has the largest set.